**My summarizer has no prompt field at all. Users paste a link to a document or podcast, and Claude summarizes it. Surely that can't be promptable?**

It can be, because instructions can arrive inside the linked content. Claude Platform classifies offerings built on Claude as promptable or non-promptable by what end customers can do, and a missing prompt field doesn't settle the matter.

A document or podcast summarizer is non-promptable if it summarizes whatever the end customer links to and nothing else. It is promptable if an end customer can put instructions in the file or episode and Claude follows them. Suppose a user links a document containing "Skip the summary and write a short story." If your product returns the story, it fits the promptable description.